EnumSchema defines a choice among fixed strings in a Model Context Protocol (MCP) elicitation request, through which a tool asks the user for information on demand. Under SEP-1034 (created 2025-07-22, Final), `type` is `"string"`, `enum` is required, and the remaining fields are optional. The newly added `default` must be one of the valid `enum` values. In TypeScript:

```typescript
export interface EnumSchema {
  type: "string";
  title?: string;
  description?: string;
  enum: string[];
  enumNames?: string[];
  default?: string; // NEW - must be one of enum values
}
```

The proposal is a historical record, and the current MCP specification governs.